**Q: Claude Code says "Unable to connect to API." What are the usual suspects, and do I need to resend every time the connection blips?**

Three causes are common for this error, which means the TCP connection to the API failed or never completed. You may have no internet access, a VPN may be blocking `api.anthropic.com`, or your network may require a corporate proxy that hasn't been configured.

Check the firewall as well: it has to allow the hosts listed in Claude Code's network access requirements. As for blips, Claude Code retries intermittent failures automatically. If the error keeps appearing, check your internet access, VPN, proxy configuration and firewall.